**Q: What decides whether model calls from self-hosted Claude Managed Agents get Legacy ZDR when they're routed through Microsoft Foundry?**

The deciding factor is the Azure subscription that holds your Foundry resource. When Anthropic has enabled legacy zero data retention (Legacy ZDR) for that subscription, the model calls that your server makes for self-hosted Claude Managed Agents are covered in the same way as any other Foundry call.

So look at where the resource lives. If it sits in a subscription without Legacy ZDR, the calls don't have it, because zero data retention on another Azure subscription or on a Claude Console organization doesn't carry over. Eligible customers can request Legacy ZDR from their Anthropic account team or Microsoft seller, subject to Anthropic's approval. The usual feature eligibility rules and exclusions for Legacy ZDR still apply.